One component is easy to overlook when standing up SPIRE for Claude API access, because a default install does not contain it. Anthropic's `discovery`-mode federation reads an OIDC discovery document, so something has to serve that document where Anthropic can reach it publicly. After deploying SPIRE Server and Agent, add that piece as a separate service next to the server. It is the SPIRE OIDC Discovery Provider.